**Model guidance in the Claude Code Migration Kit**

The model guidance in the CLAUDE.md of Anthropic's Claude Code Migration Kit says that token spend concentrates in loops and that "blast radius decides the tier, not task prestige." It assigns tiers by role:

- Rulebook authorship and amendments: the largest available model, since the work is one-time and every error replicates into every translated file.
- Skeptic reviewers: largest or mid tier, depending on gap complexity.
- High-volume translation implementers: mid or small tier, because two reviewers and a compiler stand behind them.
- Fixers: mid tier, as the compiler is the real referee.